`label_name` is the name a file gives to a Microsoft Purview label, up to 256 characters, in the Compliance API. It is returned only in file metadata and on the files of chat messages, and it does not appear in the Activity Feed. The value can differ from the label's display name in Microsoft Purview, so use `label_id` to look the display name up. It is null or absent when no name was recorded.